**Q: Surely Anthropic doesn't charge for a structured outputs response that came back with empty `content` and `schema_enforcement_failed`?**

It does: you're billed for the response even though it failed to match your schema. Count these responses in your cost estimates.

Empty `content` is one of the expected shapes for this stop reason, which models later than Claude 5.5 can return on the Claude API. The `content` array can have nothing in it, and the JSON can be missing entirely or stop partway through. Code that indexes the first content block or parses whatever text is present can break on any of these forms. Check `stop_reason` first, and discard the response when it's `schema_enforcement_failed`.